**A colleague sent a link to a classic project. Is that enough to tag it?**

The link alone is not enough. For a classic claude.ai project, which bundles chats, the URL contains an ID other than the one that Claude Enterprise project tag requests use in the beta Admin API. Look the project up instead in a CSV export from claude.ai, in the Compliance API, or in the Analytics API, which needs an Enterprise Admin API key with the `read:analytics` scope. The ID to use starts with `claude_proj_`.